An organization that already has a zero data retention (ZDR) arrangement for the Claude API cannot turn on HIPAA readiness by the self-serve route, which is the Claude Console flow built on the standard Business Associate Agreement (BAA). The question of how a BAA works alongside ZDR is answered in Anthropic's HIPAA Implementation Guide. You can find that guide at https://trust.anthropic.com/resources, the resources page of the Anthropic Trust Center.